# Questions and answers: default prompt caching in the Claude Agent SDK

**Do I have to enable prompt caching?**
No. The Claude Agent SDK, in both TypeScript and Python, applies prompt caching on its own to lower the cost of repeated content.

**How long does a cache entry last?**
That depends on its TTL (time to live), and the default for your own turns depends on how you connect. It is 5 minutes with an API key, and also on Amazon Bedrock, Google Cloud's Agent Platform, Microsoft Foundry and Claude Platform on AWS.

**Is it different on a Claude subscription?**
Yes, while you remain within the plan's included usage. Your own turns, and some helper requests that Claude Code makes beside them, get a 1-hour TTL without the `ENABLE_PROMPT_CACHING_1H` environment variable. When you start drawing on usage credits, Claude Code moves those turns to 5 minutes. A `promptCacheTtl` setting of `1h` prevents that drop for the main conversation.

**My sessions share a system prompt, so why does each one pay full input price?**
Check the gap between them. With a 5-minute TTL, sessions separated by more than 5 minutes find the cache expired, even when the system prompt and context are identical.

**Do subagents use the same TTL as my turns?**
They belong to a different bucket. Your turns share the main conversation bucket with the helpers that Claude Code runs inline. Requests outside that conversation, subagents among them, have a TTL control of their own.